# Triage walkthrough: refused role requests in a security alert

A security analyst gets an alert that several requests to assume IAM roles were refused. The roles belong to an Amazon S3 bucket that the company uses as customer-owned storage for Enterprise Frontier Safeguards (EFS), a beta offering on Claude Platform.

**Step 1: find the records.** The analyst opens AWS CloudTrail **Event history** and switches the region to `us-east-2`, because the view covers only one AWS region at a time. CloudTrail logs a call in the company's own account whenever Anthropic assumes one of the roles. Nothing had to be configured in advance, and the records stay available for 90 days.

**Step 2: read the source identity.** Every record of an assumed role includes a source identity, a value that names the kind of work Anthropic was doing. The calls that follow in the same session carry that value as well.

**Step 3: sort the refusals.** Anthropic's **Test setup** check and its daily bucket check send some requests in which the external ID or the source identity is missing or wrong. The roles are required to turn these down.

| Refused request | Verdict |
| --- | --- |
| External ID or source identity missing or wrong | Expected |
| The company's external ID plus a source identity that the role accepts | Not expected; an AWS organization policy might be blocking Anthropic |

Every refused request in this alert lacks an external ID, so the refusals match the expected pattern.

**Step 4: know what was not visible.** The analyst finds no object reads, writes, or deletes. Those are Amazon S3 data events, and **Event history** omits them. CloudTrail records them once data event logging is turned on for the bucket, and AWS bills for that logging.